The `{domain}.{action}` pattern names the event types on the session stream of Claude Managed Agents (beta): `agent.message` has the domain `agent`, and `session.status_idle` has the domain `session`. Webhook event types are a separate set, and some of their names do not match the stream's. One example is the idle status, which a webhook handler must recognize as `session.status_idled`, with a final "d" that the stream's `session.status_idle` lacks.